Turning telemetry on, or choosing what content it captures, is out of reach for `env` in `.claude/settings.json` and `.claude/settings.local.json` as of Claude Code v2.1.282. Those files may still switch some capture off: a value such as `0` works for `OTEL_LOG_TOOL_DETAILS`, `OTEL_LOG_TOOL_CONTENT`, and `OTEL_LOG_USER_PROMPTS`, while other values for them are dropped. No such exception exists for `OTEL_LOG_ASSISTANT_RESPONSES`, for `OTEL_RESOURCE_INCLUDE_HOST` (adds the machine's name and ID), for the beta pair `ENABLE_ENHANCED_TELEMETRY_BETA` and `CLAUDE_CODE_ENHANCED_TELEMETRY_BETA`, or for `CLAUDE_CODE_ENABLE_TELEMETRY`.